**What does "redemption temporarily unavailable" say about my token?**

*Everything worked for days, then one Claude fallback credit retry returned this. Did I build the request wrong?*

It doesn't point to a mistake in your request. The message means that the token can't be checked at the moment:

```text
fallback_credit_token: redemption temporarily unavailable
```

Look at the status too. Other token errors in the fallback credit beta (`fallback-credit-2026-07-01`) are 400 `invalid_request_error` responses, while this one is a 529 `overloaded_error`. Hold on to the token and send the same request with it again, staying within the token's 5 minutes. Past that window you get `has expired; retry without it`, and the request must go out without the token.